# How to set up Claude Tag to triage an escalations channel

These steps make Claude Tag, which is Claude added to a channel as @Claude, responsible for sorting a support team's incoming escalations.

1. **Connect your ticketing tool.** Part of the triage job is matching new escalations to earlier tickets.
2. **Turn proactive replies on for the channel.** With them on, Claude triages each escalation without being tagged.
3. **Write the triage instruction.** State that only a P1, the urgent severity level, should mention a person. Then check what the channel's history already shows. If your severity levels, the owners and the P1 contact are not visible there, add them to the message.
4. **Send the instruction once, in the escalations channel.** This gives Claude the job as a standing responsibility, an ongoing duty instead of a one-time request.

An instruction could be worded like this, with your own details in the brackets:

> @Claude, from now on triage every escalation posted here. Set a severity and an owner in its thread, match it to earlier tickets, tag the team that owns it, and draft a first response for an agent to send. Mention a person only for a P1. Severity levels: [list]. Owners: [list]. P1 contact: [name].

There is no need to repeat the message. Each new escalation gets its severity and owner in its own thread, tagged or untagged.

**Tell your agents about one check.** Before anyone merges tickets or sends a reply that Claude drafted, that agent should open the ticket Claude matched and read the draft.